`BetaDeletedSkill` is one of four type names used by `client.beta.skills` on Claude SDK releases that no longer send `skills-2025-10-02`, such as Python SDK 1.2.0 and later. The others are `BetaSkill`, `BetaSkillVersion`, and `BetaDeletedSkillVersion`, and the shapes match what `client.skills` returns. PHP names the two version types `SkillVersion` and `DeletedSkillVersion`. On these releases the namespace takes beta names for Skills features that are in beta through `betas`, written `Betas` in C# and Go, `.addBeta()` in Java, and `.add_beta()` in Rust.